**Fetching an engagement's attachments, events or survey in Zoom Contact Center**

An engagement's attachments, events and survey each have a separate read endpoint in the Zoom Contact Center API. The pattern is a GET to `/contact_center/engagements/{engagementId}` with one more segment added. The `/survey` segment, in the singular, corresponds to `getEngagementSurvey`, and `/events` corresponds to `getEngagementEvents`. For `/attachments`, the operation ID in the Zoom plugin's rest-api reference (anthropics/knowledge-work-plugins) starts with a capital letter: `ListAttachments`.